**Test plan for a Python parser of Security posture responses**

These cases exercise code that consumes the JSON from the Compliance API's Security posture endpoint, which lists an organization's security controls and their results.

**Envelope.** Assert that `type` equals `security_posture`, its only value, and that `organization_id` holds the UUID that was requested. Assert that `comments_status` is a string. It says whether attestation comments were read, and `not_enabled` is one example.

**Null handling.** The API sends every field, using `null` where there is no value, so fixtures should keep all keys. Include a manual control, whose `current_value` is `null`, and an automatic control for which no value was read, which also has a `null` there. Add a control with no recommended value for the organization:

```python
control = {
    "id": "allowed_invite_domains",
    "display_name": "Allowed email domains",
    "section": "identity_access",
    "setting_name": "allowed_invite_domains",
    "status": "descriptive",
    "rating": "descriptive",
    "current_value": "example.com",
    "desired_state": None,
    "attestation": None,
}
```

**Time ordering.** A timestamp has either six fractional digits or none. Sorting the strings gives the wrong order within one second, as this check shows (Python 3.11 or later):

```python
from datetime import datetime

a = "2027-02-09T09:00:02Z"
b = "2027-02-09T09:00:02.417305Z"
assert b < a  # string order is wrong
assert datetime.fromisoformat(a) < datetime.fromisoformat(b)
```

**Sections.** Feed in each of the 10 `section` values: `capabilities`, `chats_desktop_mdm`, `claude_code_admin_console`, `claude_code_managed_settings`, `connectors_integrations`, `cowork_admin_console`, `cowork_desktop_mdm`, `data_privacy`, `healthy_adoption`, and `identity_access`. Then feed in a made-up eleventh value. Because more can be added, the parser passes only if it groups that control under its own new section.